**I've got Claude Desktop on my Mac and keep seeing quick entry mentioned. What would I realistically use it for?**

Quick entry opens Claude from any app with a keyboard shortcut, and it's built for moments when you want help without breaking your flow. For code review and debugging, you can share an error message or an application window directly with Claude. For quick answers, you ask without switching away from your current task. During research and writing, you can capture a screenshot while browsing and ask a question about it. For brainstorming, voice dictation lets you work through ideas hands-free while thinking or moving around. Quick entry needs macOS 12 or later, and voice dictation needs macOS 14 or later.